Automating governance, risk and compliance (GRC) work across the full lifecycle of controls, policies, risks, evidence, frameworks, vendors, personnel, and devices is the stated purpose of the MCP (Model Context Protocol) server behind the Drata plugin for Claude. That claim comes from Drata's Claude marketplace listing, which says all aspects of GRC can be automated this way, with the work happening directly inside the Drata platform.